**OK to launch Claude Code from the shell where I test my Managed Agents server?**

*I exported the URL and key for our self-hosted Claude Managed Agents server and want Claude Code's help with the client. I may restart containers with `docker compose` there too.*

Open another terminal for both. Claude Code and `docker compose` read `ANTHROPIC_BASE_URL` and `ANTHROPIC_API_KEY`, the same two variables that you just pointed at your self-hosted server, so neither should run in a terminal where they hold those values.

Keep the terminal with the exports for that server alone. Any `ant` CLI command that you type there reaches your server, for example:

```bash
ant beta:agents list
```

SDK scripts started from that terminal reach it too, since the SDK reads the same variables. Use a terminal without those exports for Claude Code and `docker compose`.